`shared/computed-figures.md` is a file in the Claude for Manufacturing plugin, which lives in Anthropic's claude-plugins-official GitHub repository at `plugins/claude-for-manufacturing/`. Its title is "Computed figures — a number is printed, never retyped." The file is marked as shared across the plugin, and it states that every skill that reports a number follows it. The plugin's skills cover plant work such as quoting make-to-order jobs, writing nonconformances and 8Ds, diagnosing breakdowns and reporting the morning numbers.